A plant controller is about to confirm an hourly machine rate, and nobody in the chat has said who is signing off on it. She would rather not put a name down until she has talked to the owner.

The Claude for Manufacturing plugin's shared reply rules cover this case. When the approver's name has not come up in the conversation, Claude asks once, in the same turn as the request for the yes: "Who should I record as approving this?" If the controller declines, Claude records `not given` and tells her that it did so. It never fills the name in itself, because the person typing is often not the person whose name belongs on the record.